Elena maintains her company's Claude Code plugins in a git repository. She has an experimental version on a side branch and wants three volunteers to try it before it is merged. Her workaround has been to copy the whole thing into a second repository just so testers have something to point at.

The duplicate is unnecessary since Claude Code 2.0.28 (October 27, 2025), which added branch and tag support for git-based plugins and marketplaces. It uses fragment syntax: a `#` after the repository reference, followed by the branch or tag name.

```
owner/repo#branch
```

Elena gives her testers the repository reference with the experimental branch's name after the `#`. Because tags are supported too, she can point everyone else at a tagged release in the same way. The syntax covers both git-based plugins and git-based marketplaces, on version 2.0.28 or later.